**Q: Doing a model audit. What was the timeline for Claude Opus 4.1 going away, and what replaced it?**

Anthropic announced the deprecation of Claude Opus 4.1 on June 5, 2026. The affected model ID was `claude-opus-4-1-20250805`. Retirement on the Claude API was scheduled for August 5, 2026, two months after the announcement. The recommended migration target was Claude Opus 4.8, whose ID is `claude-opus-4-8`. For your audit, search configuration and code for the full string `claude-opus-4-1-20250805` and move those Claude API calls to Claude Opus 4.8.